**Q: I came across something called Vouch in the Claude plugin marketplace. What is it, and what does the "Verified" label on it mean?**

Vouch is a plugin listed in the Claude plugin marketplace at claude.com/marketplace/plugins/vouch, under the tagline "Stage. Verify. Promote." Its components deal with running pipelines in stages, checking claims, and comparing candidate changes to Claude Code artifacts. The listing gives Vouch's developer tier as Verified. According to the marketplace, Verified plugins come from developers whose identity Anthropic has verified, so the label is a statement about who the developer is.